**We moved some Claude agent turns into a batch job. The ones with the wait tool never returned a 400, but they show up as `errored`. Is that a bug?**

That is the expected behavior. Batch processing on Claude Platform doesn't support async tools. Inside a batch, a Messages API request that includes the wait tool, or that sets the `status` field on a `tool_result` block, ends with an `errored` result instead of a 400 error.

Either feature triggers the failure alone: a request with the wait tool fails, and so does a request with a `tool_result` that carries `status`. The fix is to send such requests outside a batch. When you sort work into batch and non-batch requests, check for both the wait tool and the `status` field.